Anthropic's Model Safety Bug Bounty Program sets a rule about which email address a participant uses with Claude Console. Each participant must create a Claude Console account with their @wearehackerone.com email alias. The Program is Anthropic's ongoing search for universal biological jailbreaks of its Constitutional Classifiers system, it is run through HackerOne, and accepted applicants receive their invite on that platform.